**Q: My understanding is that AIG's Claude tool sped up submission reviews by only looking at a sample of them. Is that how it got the savings?**

No, coverage was complete where the tool was in use. Anthropic's case study on AIG reports that, where it was deployed, Underwriting by AIG Assist enabled review of 100% of applicable submissions. It also reports that the tool, which AIG built with Anthropic on Claude, cut submission review time by more than 90%. Both figures carry the same condition: they apply where Underwriting by AIG Assist was deployed, and the 100% figure refers to applicable submissions. Reviewing every applicable submission was something AIG had lacked the resources to do in 2023.